Choosing time to first output (TTFT) as the metric in `/claude-api latency-optimize` makes most sense when a person watches Claude's reply stream in, as in a streaming chat. TTFT measures the delay until the first text or tool call appears, after any thinking. It has a limitation: in an application that doesn't stream, first-output timing means little until streaming is added. If a developer picks TTFT for such an application anyway, the workflow uses that choice and says plainly what the timing can and can't show.